Mei, a graduate student on the Free plan, had left Claude Haiku 4.5 selected in Claude Mobile for months. One day in early November 2026 she noticed that the model name by the send button read Claude Haiku 5.5, though she had changed nothing herself.

Claude made that switch. When Anthropic removed Haiku 4.5 from the model selector on October 29, 2026, anyone on the Free, Pro, or Max plan who had it selected in chat, Claude Cowork, or Claude Design was moved to Haiku 5.5, its replacement. The model selector is the menu for choosing which model answers. Mei can stay on Haiku 5.5 or pick another model: in a chat she clicks the model name beside the send button and chooses one, or opens "More models" for further options. Haiku 4.5 no longer appears there on her plan.